To get a warning whenever a file that may hold sensitive data is edited, users of the hookify plugin can look at a ready-made example. Hookify, part of Anthropic's anthropics/claude-plugins-official repository on GitHub, turns markdown files with YAML frontmatter into hooks that display a message when a pattern matches. The example written for this purpose is stored at plugins/hookify/examples/sensitive-files-warning.local.md, and the rule it defines is named `warn-sensitive-files`.